**Filtering Notion `date` properties**

A `date` property in the Notion API has the value `{start, end?, time_zone?}`. It supports these filter conditions:

```
equals, before, after, on_or_before, on_or_after,
is_empty, is_not_empty,
past_week, past_month, past_year, this_week,
next_week, next_month, next_year
```

The relative conditions, from `past_week` through `next_year`, take `{}` as their value. The `created_time` and `last_edited_time` properties use date conditions too. The list comes from the notion-api skill in Anthropic's claude-tag-plugins repository.